Before a large change, or during a code review, you may want Claude to study the codebase and deliver a plan first. The Claude Agent SDK provides this through the `plan` permission mode. Expect your `canUseTool` callback, which handles approvals, to receive most file-tool edits outside protected paths while Claude plans, whether or not an allow rule matches or a `PreToolUse` hook returned `allow`. `AskUserQuestion` calls reach the callback as well, even with a matching allow rule.